An online course builder generates quiz questions, formats lesson outlines and writes auto-graders for programming exercises. After adopting Claude Opus 5, the team still uses a table of settings tuned for an earlier model and wonders whether the bill could be smaller.

That table should be replaced by a fresh effort sweep, which means running the team's evals at each level of `output_config.effort`, the Messages API setting for token spending. Claude Opus 5 supports all five levels, and `high`, the default, is the starting point.

From there, `low` and `medium` can be used liberally as the main control on token cost and response time, wherever the evals show quality holds. Quizzes and outlines are natural candidates to test. Demanding coding and agentic work can step up to `xhigh`, and `max` is for a task that justifies unconstrained token spending.